Ingrid designs automation for an asset manager. She wants one agent to pass work to another under her own system's control, and she needs to see the configuration files before committing to anything.

The `managed-agent-cookbooks/` directory of anthropics/financial-services (Claude for Financial Services) is where she should look. It has one directory per agent, covering `agent.yaml`, leaf-worker subagents, steering-event examples and per-agent security notes for Claude Managed Agent deployment. Each template references the same system prompt and skills as its plugin counterpart, so the deployed agent is built from the same material as the plugin version.

For passing work along, `scripts/orchestrate.py` is a reference event loop. It routes `handoff_request` events between agents via the user's own orchestration layer, which in Ingrid's case is the system she runs. Subagent delegation (`callable_agents`) is a Research Preview capability, and the per-agent READMEs give handoff guidance.